**`plugins.shares.list`**

`client.beta.organization.plugins.shares.list(plugin_id, **params)` is a beta method in the Anthropic Python SDK that lists the shares of one organization plugin. It takes the plugin's ID as its first argument, calls GET /v1/organizations/plugins/{plugin_id}/shares and returns `SyncPageCursor[BetaPluginShare]`. It is the only method on `plugins.shares`, so that resource has nothing for creating, updating or deleting a share.

```python
# client is an SDK client; params holds request parameters
shares = client.beta.organization.plugins.shares.list(plugin_id, **params)
```